A freelance developer, Tomás, has written a set of reusable instructions for his agent and saved them as `.claude/skills/security-check/SKILL.md`. He spends a while hunting for a function that would register the file with the Claude Agent SDK. There is none to call. The file is an Agent Skill, and once it exists on disk the SDK makes it available, provided the session loads its filesystem setting sources, as default `query()` options do.

From then on it can run in two ways. Claude invokes it on its own when a request matches the skill's `description`, so a prompt about checking the project for security issues can trigger a skill described as "Run a security vulnerability scan". When Tomás wants the scan for certain, he dispatches it himself by sending `/<name>` as the prompt, in this case `/security-check`.